Nadia leads a small engineering team at a logistics firm. She wants an assistant that can work inside the company's software, follow her dispatchers' procedures, and hand back a completed spreadsheet, and she wonders whether the pieces for that are out of beta.

Anthropic's article "Build production agents with computer use, the Skills API, and the Files API" announced that all three became generally available on the Claude Platform. Computer use, which lets an agent operate software it can see, also added a new browser use tool for agents that work in web applications. According to Anthropic, the pieces together let developers build agents that operate software, apply a team's expertise, and return finished files. In Nadia's plan, computer use would drive the software, the Skills API would carry the dispatch procedures, and the Files API would hold the finished spreadsheet.